**Who can pick a usage-report Project from inside a Claude Code session**

Choosing a claude.ai Project for usage reports mid-session is an Enterprise plan capability, and whether an organization gets it depends on its data and compliance setup. The developer must be signed in with a claude.ai account, in a session that is not a cloud session and that talks to the Anthropic API itself instead of a gateway, a custom base URL or another provider. The environment variable `CLAUDE_CODE_ATTRIBUTION_HEADER` must not be `0`. With those conditions met, plus feature-flag fetching and Claude Code v2.1.345 or newer, the command to use is `/project`.